A teaching assistant moves from a stronger model to a weaker one and fears that some of the error checks on her students' practice proofs will be skipped. She uses the math-olympiad skill, a Claude Code plugin from the anthropics/claude-plugins-official repository.

Its `model_tier_defaults.md` shows that no tier drops any. The pattern sweep, a run through the skill's verifier patterns (specific adversarial checks on a proof), covers all 12 patterns on Haiku, Sonnet and Opus alike. What differs is how the sweep is framed. For Haiku the file says "Haiku can follow a checklist, the patterns are the scaffold." Sonnet's entry is simply all 12. Opus also covers all 12, but gives each pattern its own dedicated agent. Whichever of the three tiers the assistant chooses, the defaults call for the complete list of twelve.